A single response from Claude through the Messages API can hold more than one tool call. The developer's code does not have to work through those calls one after another, because it can run them all at the same time. This approach is called parallel tool use, and Claude Academy includes it in "Tool use with the Messages API", a course on making working tool use reliable, responsive, and cheaper to run.